**Q: No exception, no output. PHP just sits on the line that opens my Claude Managed Agents event stream. Surely the SDK's built-in HTTP client handles streaming?**

Not for this call. By default the Anthropic PHP SDK uses a PSR-18 client (the standard PHP HTTP client interface) that buffers responses. A session's event stream is open-ended, so a buffering client never finishes reading it and `streamStream()` never returns. That is a known cause of the hang you describe.

Create a Guzzle client with streaming turned on and hand it over as the `transporter` request option:

```php
$streamingClient = new GuzzleHttp\Client(['stream' => true]);

$stream = $client->beta->sessions->events->streamStream(
    $session->id,
    requestOptions: ['transporter' => $streamingClient],
);
```

Guzzle installs alongside the SDK with `composer require "anthropic-ai/sdk" "guzzlehttp/guzzle"`. The Managed Agents methods are beta and sit under `$client->beta`.